"Design spec from scattered threads" is a Claude Academy use case for design work in Claude Cowork. It shows how to have Claude assemble one review-ready design spec from material spread across several places: Slack threads, meeting notes and screenshots. The use case is listed at 10 minutes, and its worked example is a checkout redesign whose files sit in a folder named Design / Checkout-Redesign.